**One team, three codebases, one embeddings provider**

Picture a Claude Platform project with a Python indexing job, a TypeScript web service and a shell script for quick checks. All three need embeddings, numerical representations of text, and Anthropic does not provide a model for them. Voyage AI can serve each part. The shell script sends HTTP requests to the Atlas Embedding and Reranking API. The web service uses Voyage AI's official TypeScript client, pointing `environment` at `https://ai.mongodb.com/v1` when its key comes from MongoDB Atlas. The indexing job imports the official `voyageai` package, at version 0.3.7 or higher for an Atlas key.